**The `file` field of an eligibility list version**

`file` is a field in the example response of the Claude API's beta Get Eligibility List endpoint, which only Anthropic-approved platforms can call. Each eligibility list version is one file, and this object describes that file with a `sha256` hash and a `size_bytes` size:

```json
"file": {
  "sha256": "9f86d081884c7d659a2feaa0c55ad015a3bf4f1b2b0b822cd15d6c15b0f00a08",
  "size_bytes": 5641440
}
```